**Retiring the duplicate file**

An independent consultant, Mei, maintains two copies of her report-formatting instructions: one for Claude Code and one for upload to claude.ai. The copies keep drifting apart.

A single skill can serve both if its `SKILL.md` frontmatter follows the Agent Skills spec. Claude Code accepts all six spec fields (`name`, `description`, `license`, `compatibility`, `metadata`, `allowed-tools`), so such a header loads there without changes. Staying within those six also avoids the unexpected-key error on claude.ai uploads, the Skills API and `package_skill.py` packaging.

```yaml
---
name: client-report
description: Formats client reports in the house layout
metadata:
  owner: mei
---
```

Passing the key check doesn't cover every rule. The Agent Skills spec and the Skills API requirements define everything else those paths validate. Mei also keeps Claude Code-only body features out of the file, because they don't function in claude.ai chat or through the API.